**Q: Our provisioning job has created well under 500 domain entries in a Claude Tag Bundle, yet it just failed with `domain_limit_exceeded`. Doesn't the cap only count API-created entries?**

It counts all of them. With the Claude Tag API, in beta for Claude Enterprise organizations only, you can keep adding domain entries until the Bundle holds 500, and entries that people added are part of that total. Once the Bundle is at 500, a `POST /domains` request for one more returns `400` with the error code `domain_limit_exceeded`.

To see what fills the Bundle, call `GET /domains` under `https://api.anthropic.com/v1/organizations/claude_tag/bundles/{bundle_id}`. That endpoint returns a paginated list, so go through every page when you count.